Anthropic Human Review can be turned off by an Organization Admin after the organization accepts the terms for Enterprise Frontier Safeguards (EFS), a beta. The step has a lasting consequence on Claude Platform and on Claude Models on Google Cloud (Anthropic managed). There, turning it off for a workspace turns on Access Transparency for that workspace. Access Transparency records Anthropic personnel access to the data it covers, and it can't be turned off afterward.